**Report spec (report-builder skill)**

A report spec is the fixed structure that the report-builder skill resolves every report to before any data is pulled. The skill belongs to Anthropic's Small Business plugin, published in the GitHub repository anthropics/knowledge-work-plugins. Once a business owner has described a report, the spec captures its name, cadence, period, comparison, grouping, metrics, sources and notes. The spec is what gets saved, and it is what makes the report repeatable.